**Adding instructions mid-conversation while staying cached**

Instructions that enter a Claude Code conversation as a new user message leave all earlier content alone, and the cached start of the request keeps matching. Invoking a skill or a command works this way, placing its instructions at the point of invocation. If such an invocation is nonetheless followed by a slow uncached turn, look at its `model` value, because when that value applies, the turn can be a model switch.